**Q: When can I test my MCP server against an SDK that supports the upcoming spec?**

Tier 1 SDKs, one of the tiers in the Model Context Protocol SDK tiering policy, publish beta versions 1.5 months before a specification release. That leaves client and server developers half a month to report issues before hard freeze, which comes 1 month before release and restricts specification changes to critical fixes. Tier 1 SDKs also publish stable versions before the specification itself is published.

Two limits apply. These deadlines cover only the features required by the tiering policy, not experimental features or extensions. SDKs in other tiers are encouraged to publish betas on the same schedule.